# Code review: a `spawn-runner` hook keyed on the wrong ID

*Setting: a Claude Code self-hosted environment (public beta, Team and Enterprise plans), where the orchestrator runs this hook once per spawn request to start an on-demand runner as a Kubernetes Job.*

```bash
name="runner-${CLAUDE_RUNNER_SESSION_ID}"
cat "$CLAUDE_RUNNER_WORK_ORDER_FILE"   # debug
# ...submit a Job called "$name", then wait for it to finish...
```

**Line 1, blocking.** The session ID repeats on every request for a session, while the order ID is new each time. Suppose the runner exits and the user later sends a message, re-opening the session. The hook builds the same name, and if the first Job still exists, no new workload is created and no runner starts. Every later request goes the same way, so the session stays **Queued**, shows **Failed**, or times the hook out. Build names and dedup keys from the order ID:

```bash
name="runner-${CLAUDE_RUNNER_ORDER_ID}"
```

**Line 2, blocking.** Both stdout and stderr of this hook land in the orchestrator's log. Neither may carry secrets, and the work-order file holds a signed JWT. Delete the line.

**Line 3, blocking.** Exit once the Job is submitted, because a waiting hook delays its orchestrator's next hooks. A hook still waiting when `--hook-timeout` ends adds a `timed out after` line to the orchestrator's log, and 10 such requests in a row move the session from **Queued** to **Failed**. Its spawn error is the stderr tail or, with empty stderr, `spawn-runner hook timed out after 60000ms`, where the number is the timeout in milliseconds.

**Job spec, requested.** Nothing removes the workload when the runner exits. Set `ttlSecondsAfterFinished` on the Job. A VM-based version would have the start script delete the VM afterwards.